# Help desk replies to platform administrators about the 5.2 models

**"Do we need approval before calling Claude Fable 5.2?"**
On the Claude API, no access approval is required. The model is also offered on Amazon Bedrock (`bedrock-runtime`), Claude Platform on AWS, Claude Models on Google Cloud (both Anthropic managed and Google managed), and Microsoft Foundry.

**"Then why can't we reach Claude Mythos 5.2?"**
It has the same capabilities but is limited to organizations verified through Anthropic's verification programs, for example the Cyber Verification Program. Apply to the program that covers your use case, or contact your Anthropic account team.

**"Claude Fable 5.2 requests work in one workspace on the Claude API and fail in another."**
Compare their retention settings. Both 5.2 models are designated Covered Models and need 30-day data retention, and a request from an organization or workspace without it fails. Legacy zero data retention (Legacy ZDR) arrangements exclude these models unless Anthropic expressly authorizes them. With such an arrangement, talk to your account team or configure retention for individual workspaces.

**"Will 5.2 traffic draw down the rate limit our older models use?"**
That depends on the model family. Claude Fable 5.2 has a limit of its own, apart from the combined one shared by Claude Fable 5.1 and Claude Fable 5. Claude Mythos 5.2 draws on one combined limit together with Claude Mythos 5.1 and Claude Mythos 5.

**"Can we run either model on Priority Tier?"**
Neither is supported there. Both do support fast mode in Messages API requests, but check the platform availability listed for each model before relying on it.